**The four words behind "4D"**

At a staff meeting, a high school history teacher named Lorraine hears a colleague mention "the four Ds" of working with AI. She jots down two of them, misses the others, and later wants the complete list and a place to study it properly.

The colleague was referring to the 4D framework, which Claude Academy teaches in AI Fluency: Framework and foundations. Its four parts are:

1. Delegation
2. Description
3. Discernment
4. Diligence

All four begin with the letter D, which accounts for the name. AI Fluency: Framework and foundations uses them to teach effective, efficient, ethical, and safe collaboration with AI. Lorraine can reach it through the "Claude for personal use" collection at https://academy.claude.com/collections/claude-for-you, where it is listed under "Build your AI fluency."